**Programmatic, pairwise, pointwise and human grading**

Programmatic check, pairwise blind comparison, model-graded pointwise rubric and human spot-check are the grading methods available when evaluating a Claude-powered app, listed roughly from cheapest to most expensive. The first uses code, the second has a judge model choose between two outputs, the third has a judge score one output against criteria, and the fourth relies on a person. The method to choose is the cheapest one that genuinely measures what matters, and that turns on whether the app's output space is constrained or open-ended.